**Where the changelog, tag and wheels of a Python SDK release come from**

The changelog entry for a release of the Claude Agent SDK for Python is generated using Claude, as one step in a longer job. That same job produces wheels for 5 OS targets, uploads to PyPI, brings the version files up to date, pushes to the `main` branch, and finishes with a git tag and a GitHub Release. In the claude-agent-sdk-python repository, all of these steps belong to the reusable workflow `build-and-publish.yml`.